**Monitoring changes in tool behavior**

Tool behavior in a Claude custom connector can change after the connector is set up. A custom connector links Claude to a remote MCP server, and that server's developers define what its tools do. They may update tool behavior unexpectedly, and such an update can lead to unintended or malicious behavior. Users of custom connectors should therefore monitor their tools for changes in how they behave.